**Strings or arrays? My message builder emits both for `content`, depending on role, and I'm about to aim it at Claude via the OpenAI SDK.**

For `user`, `assistant` and `tool` messages, Claude's OpenAI SDK compatibility layer takes either shape: a plain string, or an array of parts with `type` set to `text`. For `function` role messages, the supported form is a string, so have the builder emit one for that role. Assistant messages have a few extras that get dropped. Content parts of type `refusal` are ignored, and so are the message's `refusal` and `audio` fields. If an earlier refusal needs to be part of the conversation Claude reads, write it as ordinary text content.